A developer is designing a library catalogue bot that finds an author's record, then fetches that author's books, then checks which copies are on the shelf. She believes that Claude can run several tools in sequence only if it reasons between them, and wonders whether the whole design hangs on that.

It does not. Interleaved thinking, the Claude Platform feature in which Claude thinks between tool calls, affects where thinking shows up in a turn. Chaining tool calls works both with it and without it. Without it, Claude thinks once at the start of the turn and can still call one tool after another. With it, Claude can also reason after each result, for example about which of several matching authors to follow up.